A PHP online shop has a support agent in which Claude looks up orders. When the lookup throws, the developer would like to examine the failure and replace its text before the conversation continues, but finds no point where the result can be read.

The shop relies on the tool runner in the Claude API's PHP SDK, a beta helper that runs tools and manages conversation state. This runner does not currently expose tool results before they are appended to the conversation. An exception thrown from a tool's `run` closure is caught and sent to Claude automatically as a tool result with `is_error: true`, carrying the exception's message rather than the full stack trace.

Inspecting or replacing error content requires the manual `pushMessages()` pattern, the approach the PHP SDK also uses for modifying tool results.